Server-managed settings that arrive in time on a first Claude Code launch, within the wait of up to five seconds after a startup sign-in with nothing cached, take only partial effect at once. Provided they need no security approval, their allow, ask and deny rules are in force as soon as the session opens. That session doesn't use the managed `model` setting, however, and it can start in a mode other than the one set in the managed `permissions.defaultMode`.